# Study notes: how Claude Code modes treat hosts, connectors, and browsers

Actions that reach beyond your working directory get different handling in each permission mode.

**Auto mode and sandboxed commands.** A classifier model reviews actions in auto mode. For a sandboxed command that names hosts, one review covers the command and its hosts together. Claude Code afterward checks the command's connections against the approved hosts, with no second call to the classifier.

**`dontAsk` mode and tools that need an answer.** This mode denies what would otherwise prompt. Connector tools your organization set to `ask` are denied in sessions where that setting reaches Claude Code. MCP tools marked `_meta["anthropic/requiresUserInteraction"]` are denied because the mode has no way to collect the response to their approval card. Calls matching your explicit `ask` rules are denied too, and so is the built-in `AskUserQuestion` tool, whether or not an allow rule matches it.

**`dontAsk` mode and the limits of pre-approval.** Writing an allow rule or a `PreToolUse` hook doesn't approve a read from a network path or a subscription to MCP events. It also can't approve the first file transfer from your computer to a supporting connector, other than Google Drive, Gmail, and Microsoft 365. The same limit covers recognized `rm` and `rmdir` critical-path removals like `rm -rf ~` and `rm -rf /`.

**`bypassPermissions` mode and browsers.** Claude in Chrome actions can proceed without safety checks or permission prompts. On Claude Code v2.1.345 or later, Desktop Browser pane actions can do the same.